**Asking Claude on Amazon Bedrock for a one-sentence PDF summary**

To get a one-sentence summary of a PDF from Claude on Amazon Bedrock, a developer sends the file and the request together in one user message. The PDF travels in a block keyed `"document"`, the instruction travels in a block keyed `"text"`, and the pair forms the message's content list. In Python:

```python
with open("./earth.pdf", "rb") as f:
    file_bytes = f.read()

content = [
    {"document": {"format": "pdf", "name": "earth", "source": {"bytes": file_bytes}}},
    {"text": "Summarize this document in one sentence"},
]
```